**Q: Does the web search declaration change depending on which tool I pair it with on the Claude API?**

It stays identical in both common pairings; only the second entry differs. A research agent adds code execution, so Claude can analyze what it finds:

```json
{
  "tools": [
    { "type": "web_search_20260209", "name": "web_search" },
    { "type": "code_execution_20260521", "name": "code_execution" }
  ]
}
```

Cite-then-fetch adds web fetch, so Claude can retrieve the full content of the relevant results:

```json
{
  "tools": [
    { "type": "web_search_20260209", "name": "web_search" },
    { "type": "web_fetch_20260209", "name": "web_fetch" }
  ]
}
```

Both snippets show only the `tools` array of the request. The version suffixes differ: `20260209` for web search and web fetch, `20260521` for code execution.